Can a credential held in a Claude Managed Agents vault be refreshed in the background? Anthropic added that support to the beta agent harness on May 6, 2026, the same day that webhooks with vault lifecycle events arrived. The capability, called vault credential background refresh, was announced for one credential type: `mcp_oauth`.